**Knowing when a QuickDesign Meta publish job has finished**

A publish job sent to Meta from the QuickDesign CLI has reached its end state when finished and failed tasks together account for all tasks:

```
completed_tasks + failed_tasks === total_tasks
```

Before that, each task advances from `pending` to `uploading_media`, `creating_adset` and `creating_ad`, ending in either `completed` or `failed`; a failure comes with an `error_message`. Progress can be followed inline by passing `--wait` to `quickdesign meta publish`, or separately by job id with `quickdesign meta publish-status <jobId> --watch`.